The `screenshot` and `zoom` members of `computer_toolset_20260801`, the Claude API computer use toolset, are answered with images that the application places in a `tool_result`. Each image has to fit the model's image size limits at the moment it is returned. The toolset has no setting for display dimensions, and the API does not downscale on the application's behalf. An image that is too large is rejected with a validation error, so resizing belongs in the application's own capture code.